# Troubleshooting: Create Workspace is refused with HTTP 400 or 403

**Symptom.** A call to the Claude API's Create Workspace endpoint, `POST /v1/organizations/workspaces`, comes back with status 400 or 403. Several causes share status 400, so start from the value of `error.details.error_code` in the response body. Four groups of causes follow.

**The code is `workspace_policy_violation` (400).** The organization has a Workspace Policy, and this request breaks it. Read the message to learn which rule is involved. If the rule itself needs to be looked at, go to an organization admin, who can see and change the policy in the Console.

**The code is `access_transparency_required` (400).** The request depends on Access Transparency. Access Transparency is off, and this request can't turn it on. The next step is given in the error's `message`.

**The code is `key_profile_mismatch` (400).** This concerns the External Key, which is the customer-managed encryption key configuration named in `external_key_id`, and the user profile, which a request attaches with `user_profile_id`. Had the request gone through, the key and the Workspace would not have had the same user profile. Only two arrangements are allowed: the key and its Workspace have the same user profile, or neither of them has one. Compare the key's profile with the one in the request. Choose with care, because neither an attached key nor an attached user profile can be replaced or removed afterward.

**The code is `user_profile_not_found` (400) or `sandbox_egress_restricted` (403).** Create Workspace can return both of these codes as well. Among the codes specific to this endpoint, `sandbox_egress_restricted` is the only one that uses status 403.